**Q: I'm reading the monthly stats example in the Zoom plugin's usage-reporting guide. The average meeting length is just total minutes over total meetings, correct? How are the other figures built?**

Correct. In the partner-built Zoom plugin from Anthropic's `knowledge-work-plugins` repository, `getMonthlyStats` divides `total_meeting_minutes` by `total_meetings`, and returns 0 when the report has no dates. The monthly totals are sums of `meetings`, `meeting_minutes` and `participants` across the `dates` entries, and the peak day is the entry with the most meetings. Here `daily` is the response from Zoom's daily usage report, `GET https://api.zoom.us/v2/report/daily`:

```javascript
return {
  totalMeetings: daily.dates.reduce((sum, d) => sum + d.meetings, 0),
  totalMinutes: daily.dates.reduce((sum, d) => sum + d.meeting_minutes, 0),
  totalParticipants: daily.dates.reduce((sum, d) => sum + d.participants, 0),
  averageMeetingDuration: daily.dates.length > 0 
    ? daily.total_meeting_minutes / daily.total_meetings 
    : 0,
  peakDay: daily.dates.reduce((max, d) => 
    d.meetings > max.meetings ? d : max, { meetings: 0 }
  )
};
```